**Q: What makes an ordinary email get flagged by the claude-for-legal internal-investigation skill, before anyone looks for damaging wording?**

The first three of the skill's seven pull criteria (its tests for surfacing a document) turn on people, timing and topic. A document is surfaced if it contains the name of a party, meaning the complainant, the respondent, or a witness named in prior log entries. It is also surfaced if a party authored or received it during the key conduct timeframe. The third test is whether it contains keywords related to the allegation type. That keyword list is built from intake and from earlier log entries, and the skill, part of Anthropic's employment-legal plugin, tells Claude to update it as new terms emerge from accounts. Any single match is sufficient.